**Log strings `oidc token` and `token holds no role`**

Two strings in the log of a self-hosted Claude Managed Agents server identify single sign-on failures. `oidc token` marks a token that failed a check: the caller received `401`, and the same log line gives the reason. `token holds no role` marks a token whose groups match none of the `roles` entries in the issuer's `auth.issuers` settings, and the caller received `403`.